A portfolio committee member reads a trial forecast and wants to check one claim about enrollment and another about a published result. She looks for a way to trace each statement.

Anthropic's Clinical Trial Forecast skill, in the anthropics/life-sciences repository, requires every fact to be cited inline. The citation sits in brackets and takes one of four forms:

```
[NCT01234567]
[PMID 12345678]
[DOI 10.xxxx/yyyy]
[URL https://...]
```

The first is an NCT id, a trial's registry identifier. The second is a PubMed id, the third is a DOI, and the fourth is a web address. Registry facts cite the NCT id, so an enrollment figure taken from the registry record points to the trial's NCT id. A result taken from a paper can point to its PMID or DOI.